**Decide on a spending limit before the session starts**

An hour into a run, a developer notices that a Claude Managed Agents session (beta, `managed-agents-2026-04-01`) was launched with no limit on spend and tries to attach one through session update. That is not possible. Update works only on a limit the session already has, by changing it or taking it away. The limit must be supplied in the CreateSession request, through the optional, create-only `budget` field.

```json
"budget": {
  "type": "limit",
  "max_list_cost": { "amount": "2500", "currency": "USD" }
}
```

Amounts are cents, which makes `"2500"` a $25.00 cap.